Medium effort, the `medium` value of the effort parameter, is good for cost-sensitive use cases on Claude Opus 4.8 that need to reduce token usage while trading off intelligence. If a hard workload at this level shows under-thinking, meaning the model reasons less than the problem needs, raise effort as the first lever. When finer control is needed, prompt for the thinking directly.